# Design note: workspace trust and a Claude Code subagent's frontmatter hooks

**Context.** Our `code-reviewer` subagent defines two hooks, commands that Claude Code runs around its tool calls. One validates Bash commands before they run, and the other lints after file edits:

```yaml
hooks:
  PreToolUse:
    - matcher: "Bash"
      hooks:
        - type: command
          command: "./scripts/validate-command.sh"
  PostToolUse:
    - matcher: "Edit|Write"
      hooks:
        - type: command
          command: "./scripts/run-linter.sh"
```

The agent file lives in `.claude/agents/` of a tooling folder that developers attach with `--add-dir`. That folder is outside the repository of the workspace they have trusted.

**Constraints.**

- The workspace's trust grant doesn't extend to this folder. A directory added with `--add-dir` from outside the trusted workspace's repository has to be trusted separately before its subagents' frontmatter hooks run.
- An untrusted folder doesn't stop the subagent. It runs with its frontmatter hooks skipped, so neither validation nor linting takes place. Claude Code records an error in the debug log that explains how to trust the folder.
- Frontmatter hooks follow a stricter rule than hooks in settings files. Trust given to a parent folder doesn't satisfy it, and a `-p` session isn't counted as trusted.

**Options.** We can keep the file where it is and have developers accept the workspace trust dialog for that folder. We can also install it as a user-level subagent in `~/.claude/agents/` or pass the definition with `--agents`, since hooks from both run without the trust step.

**Decision.** The file stays in the tooling folder, and onboarding gains a step to trust that folder directly.